Scientists lose time and context whenever they move from one tool, database or compute environment to another, according to Anthropic, and their work is spread over dozens of these disconnected systems. The company calls this fragmentation toil and says it built a product to solve it. That product is Claude Science, which Anthropic presents as "the AI workbench for every stage of scientific research."